**Our dashboard tracks dollars per million tokens. Good enough?**

*We report Claude API efficiency to finance as a per-token rate, and it keeps trending down, so I assume we're winning.*

A falling per-token rate doesn't prove that. Claude API spend is optimized in units of cost per completed task, not cost per token. The token rate says nothing about how many turns a job took or whether it succeeded. A cheaper model that fails still bills its tokens, then the retry, then whatever the failure costs downstream. Report what one finished piece of work costs, such as a resolved ticket or a merged fix, and put a quality measure next to it. Each judgment about spend should read cost and quality together.